Seven days of Claude API usage, aggregated per day, takes a single cURL call for a Claude Console organization. Put the start and end timestamps a week apart in the URL, request one-day buckets, and send the version header along with an Admin API key:

```bash
curl "https://api.anthropic.com/v1/organizations/usage_report/messages?starting_at=2025-01-08T00:00:00Z&ending_at=2025-01-15T00:00:00Z&bucket_width=1d" \
  -H "anthropic-version: 2026-10-21" \
  -H "x-api-key: $ANTHROPIC_ADMIN_KEY"
```

The URL is the usage endpoint of the Usage and Cost API, which is a legacy API, and `bucket_width=1d` is what makes the report daily.